**BrowseComp and DeepsearchQA Compared: Anthropic's Test of Dynamic Filtering**

Dynamic filtering is a feature of Anthropic's web search and web fetch tools in which Claude writes and runs code to trim results before they enter its context window. To measure it, Anthropic ran web search on Claude Sonnet 4.6 and Claude Opus 4.6 both with and without the feature, leaving all other tools disabled. It published the results on February 17, 2026. Two benchmarks were used, and they test different skills.

*BrowseComp: one answer.* The agent must move through many websites to locate a single piece of information that has been made deliberately hard to find online. The measure is accuracy.

*DeepsearchQA: many answers.* Each research query has numerous correct answers, and the agent must find all of them through web search. The test is whether an agent can plan and carry out multi-step searches systematically without missing any. The measure is an F1 score, which balances precision and recall, so it reflects both how accurate the returned answers are and how complete the search was.

| Benchmark | Model | Without filtering | With filtering |
|---|---|---|---|
| BrowseComp (accuracy) | Sonnet 4.6 | 33.3% | 46.6% |
| BrowseComp (accuracy) | Opus 4.6 | 45.3% | 61.6% |
| DeepsearchQA (F1) | Sonnet 4.6 | 52.6% | 59.4% |
| DeepsearchQA (F1) | Opus 4.6 | 69.8% | 77.3% |

Both models improved on both benchmarks. Taken across the two, Anthropic reported that dynamic filtering improved performance by an average of 11% while using 24% fewer input tokens.